**HTTP 400 when removing a service account from a workspace**

A 400 status in reply to a membership removal is what the Claude API sends when the target workspace has been archived. Anyone who sees it after sending DELETE to `/v1/organizations/service_accounts/{service_account_id}/workspaces/{workspace_id}` can check whether `workspace_id` points to an archived workspace. The endpoint in question is Remove Workspace From Service Account, which belongs to the beta organization API.